# Schema mapping: loading Managed Agents usage into a reporting table

A reporting job for Claude Managed Agents (beta) can flatten each session's `usage` field (`Usage` in C# and Go) into one row. The field is cumulative, so fetch the session after it goes idle to capture the latest totals. An idle session's JSON contains this:

```json
"usage": {
  "input_tokens": 5000,
  "output_tokens": 3200,
  "cache_read_input_tokens": 20000,
  "cache_creation": {
    "ephemeral_5m_input_tokens": 2000,
    "ephemeral_1h_input_tokens": 0
  },
  "list_cost": { "amount": "187", "currency": "USD" },
  "active_seconds": 342.5,
  "server_tool_use": { "web_search_requests": 3, "web_fetch_requests": 0 }
}
```

| Column | Field | Handling |
| --- | --- | --- |
| Uncached input | `input_tokens` | Excludes cached tokens, so do not label it "total input". |
| Cache reads | `cache_read_input_tokens` | Tokens read from the prompt cache. |
| Cache creation, 5 minutes | `cache_creation.ephemeral_5m_input_tokens` | Five minutes is the default cache lifetime (TTL). |
| Cache creation, 1 hour | `cache_creation.ephemeral_1h_input_tokens` | Keep it separate from the 5-minute count. |
| Output | `output_tokens` | Total across all model calls. |
| Cost in cents | `list_cost.amount` | Parse the string as an integer: "187" is 187 cents, or $1.87. It is priced at public list rates. Store `currency` beside it. |
| Running time | `active_seconds` | Time with at least one thread running, overlap counted once. Runtime cost is priced on it. |
| Searches | `server_tool_use.web_search_requests` | Priced into list cost per request. |

Two columns need a decision. A fetch-count column holds no information, because web fetch requests are unmetered, carry no per-request charge, and `web_fetch_requests` reads `0`. A second time column is possible from the session's `stats` object, whose `active_seconds` sums each thread's own active time. Give it a distinct name so that nobody confuses it with the priced duration.